**Backlog triage: four feature requests the platform rules out**

Our app wraps Claude Managed Agents with dynamic workflows (beta). A workflow is a program the agent writes to run many agents, a run is one execution of it, and the run's agents work in session threads.

**Request 1: a Cancel button that sends an "end run" event.** *Redesign.* No event a client sends ends a run. The button can send a `user.message` asking the agent to stop its runs. Archiving the session can also end them, but an archive request might return 400 while a run is open.

**Request 2: kill or archive one slow thread.** *Closed.* A run's threads can't be stopped by thread ID, and they can't be archived while their run is open. The requester worried about using up the session's child-thread limit, but a run's threads are exempt from it.

**Request 3: let a reviewer agent inside a run launch its own run.** *Closed.* Runs don't nest. Starting a run is reserved for the agent on the session's primary thread, so any follow-up run has to come from that agent.

**Request 4: show the full 90-character phase title.** *Closed.* The server shortens a run's or phase's `name` to 64 characters before we receive it. The `description` has more room, since it is shortened at 256 characters.